Mac users who manage their software with Homebrew can add the Claude API's command-line tool in one line:

```bash
brew install anthropics/tap/ant
```

Homebrew is offered as a macOS route. For Linux or Windows Subsystem for Linux (WSL), and for a Mac whose owner prefers not to use Homebrew, a curl command does the installation:

```bash
curl -fsSL https://platform.claude.com/install/ant.sh | sh
```

Either command installs the same tool, the `ant` CLI.